Studios with custom workflows are not limited to default behavior when they work in Unreal Editor from Claude Code. Agent Skills that are specific to a project can override the defaults, which is how a studio's own way of working is accommodated. Support for these project-specific overrides is a listed feature of the Unreal Engine Skills plugin in the claude.com marketplace.